For `eager_input_streaming`, the Claude API tool field that sends tool input as it is generated, the recommendation to enable it applies only to streamed requests. Three forms of request qualify as streamed:

- `client.messages.stream(...)`
- `stream=True`
- the tool runner (beta) with streaming turned on

In these cases the default is to set the field to `true` on each user-defined tool, provided the client can handle invalid JSON. A non-streaming request ignores the field, so it should not be set there.